**Subagents in Claude Code: Explore, Plan and model choice**

Subagents are agents that Claude uses in the course of a Claude Code session. Several releases in the 2.0 series of Anthropic's coding tool shaped what they do and which model runs them.

The Explore subagent appeared in version 2.0.17. Powered by Haiku, it searches through a codebase efficiently, and its stated purpose is to save context. That release also put Haiku 4.5 in the model selector. When selected, Haiku 4.5 automatically used Sonnet in plan mode and Haiku for execution, an arrangement described as SonnetPlan by default. Third-party providers, meaning Bedrock and Vertex, were not automatically upgraded yet at that point. Their users could upgrade manually by setting `ANTHROPIC_DEFAULT_HAIKU_MODEL`. Pro users received Haiku 4.5 as a model option in 2.0.21.

Version 2.0.28 brought a new Plan subagent for plan mode, along with two decisions that Claude could now make itself. It could choose to resume subagents, and it could dynamically choose the model that its subagents use.

Authors of custom agents gained a control in 2.0.30, when custom agent definitions received a `disallowedTools` field for explicit tool blocking. Prompt-based stop hooks were added in the same release.

The order is therefore Explore in 2.0.17, Plan with resumption and dynamic model choice in 2.0.28, and `disallowedTools` in 2.0.30.